Encrypted full thinking plus a readable summary was the default result of extended thinking on Claude Opus 4 and Claude Sonnet 4 at their May 22, 2025 launch. A developer logging responses from these Claude 4 models on the Claude API received the summary of the thinking process. The complete version came back in encrypted form inside the `thinking` block output, in the field called `signature`.